A travel startup's weather helper rebuilds its model choice, instructions and tool list every time a traveler asks a question. The team built it on the Claude Agent SDK, where `ClaudeAgentOptions(...)` in Python (the `options` object in TypeScript) is constructed for each run. They want that setup to be defined one time and kept somewhere.

In Claude Managed Agents (beta), the per-run options object maps to a single agent-creation call. The server persists the resulting agent and versions it. In Python:

```python
from anthropic import Anthropic

client = Anthropic()

agent = client.beta.agents.create(
    name="weather-agent",
    model="claude-opus-5-6",
    system="You are a concise weather assistant.",
)
```

The team makes this call once instead of on every run. Over HTTP the same operation is `POST /v1/agents`, and on the command line it is `ant beta:agents create`.